Tomasz contributes to the Model Context Protocol (MCP) project and thinks a certain kind of request needs too many sign-offs. He assumes the people who build the project's automation can simply drop an approval step, so he drafts a message to them.

His request would go to the wrong place. In MCP, governance defines who can do what, and the MCP Infrastructure Working Group implements those decisions through standard tools and workflows. Changing approval requirements is outside the group's scope. So are setting governance policy, deciding who holds a role, and setting voting rules, moderation policy or communications policy. The number of sign-offs Tomasz dislikes is therefore a governance question. The Infrastructure Working Group's part is the tooling: once governance has made a decision, the group carries it out in its tools and workflows.